**What does a working judge prompt for F1 scoring look like? I need output I can parse.**

The Claude Cookbook's agentic search harness sends this prompt to its grader model, `claude-opus-4-6`. It passes the inputs in XML tags, allows loose wording, and demands an exact XML reply:

```
Your task is to evaluate whether a given response arrived at the correct answer.
Question: <question>{question}</question>
Correct answer (type: {answer_type}): <correct_answer>{answer}</correct_answer>
Response to evaluate: <response>{response}</response>
For each expected answer item, indicate whether it appears in the response.
Then list any answers in the response that are NOT in the correct-answer list.
Wording does not need to match exactly.
Reply in this exact XML format:
<evaluation>
<explanation>one sentence</explanation>
<correctness_details>
<item answer="expected_item_1" correct="true|false"/>
</correctness_details>
<excessive_answers>
<item>extra_item_if_any</item>
</excessive_answers>
</evaluation>
```

`<correctness_details>` holds one `<item>` per expected answer item, and `<excessive_answers>` lists extras outside the gold set. Precision, recall and F1 are computed from those two lists.